**Get Tunnel request headers**

Get Tunnel (`GET /v1/tunnels/{tunnel_id}`), the Claude API endpoint that fetches an MCP tunnel by ID, lists three headers as optional:

- `anthropic-version`, a string
- `anthropic-beta`, an array of AnthropicBeta
- `anthropic-workspace-id`, a string

The optional label on `anthropic-beta` comes with an exception. Get Tunnel belongs to the Tunnels API, a research preview that may change without a deprecation period, and that API requires `anthropic-beta` to carry `mcp-tunnels-2026-06-22`.